**Q: Install count for the Linear plugin?**

The Linear plugin's listing in the Claude plugin marketplace showed 48,038 installs. That figure appeared in the Installs field of the page at claude.com/marketplace/plugins/linear, next to a link for viewing the plugin's source. The number refers to the plugin that connects Claude Code to Linear's issue tracking platform and lets users create and manage issues, update statuses and search across their Linear workspaces from the terminal. Read 48,038 as the count that the listing displayed at one point in time.